# Glossary: special `role: "system"` messages in Claude API conversations

**Mid-conversation system message.** An operator instruction appended to `messages` as `{"role": "system", "content": "..."}`. No beta header is needed. It is available on Claude Opus 4.8, 5, 5.5 and 5.6, Claude Fable 5, 5.1 and 5.2, Claude Mythos 5, 5.1 and 5.2, Claude Sonnet 5.5 and 5.6, and Claude Haiku 5.5, depending on platform, but not on Claude Sonnet 5.

**Turn-scoped message.** A system message carrying `clear_at: "next_user_message"` (beta `mid-conversation-system-clear-at-2026-08-21`, same models and platforms as above). It renders for a single turn, so a tool-loop reminder never needs deleting. Deletion would edit the history and make the prompt cache miss from that point on.

**Cleared state.** What a turn-scoped message becomes after its turn. It remains in the transcript and belongs to the prefix, yet costs no input tokens. Old copies therefore stay where they are when new ones are appended.

**Effort-only message.** `{"role": "system", "content": [], "output_config": {"effort": ...}}`, under beta `mid-conversation-output-config-2026-07-01`. It changes effort for later turns and spares the messages cache, which a top-level `effort` change invalidates. Supported, subject to platform, on Claude Fable 5.1 and 5.2, Claude Mythos 5.1 and 5.2, Claude Opus 5, 5.5 and 5.6, Claude Sonnet 5.5 and 5.6, and Claude Haiku 5.5 with thinking on.

**Placement rules.** A system message must follow a `user` message (or an `assistant` message ending in server-tool use), must be last or followed by an `assistant` turn, and cannot be `messages[0]`. An effort-only message standing alone is exempt and accepted anywhere, though it should be added after everything already sent and kept there. Beside a system message with content, both obey the rules.